January 6 was the date Anthropic gave for a default change on Enterprise plans. Two conditions defined the organizations affected: they had to be eligible, and they had to have not chosen a setting. For those organizations, Anthropic said, Claude's spreadsheet feature, Claude Sheets, would turn on by default that day. To find out which organizations can use the feature, Anthropic points to the Help Center.